A developer at a small accounting firm wants to borrow some example code for generating spreadsheets and slide decks with Claude. Before copying anything, she has been asked by her manager to find out which license covers the examples.

The code she is looking at is the Claude Skills Cookbook, which lives in the `skills/` directory of Anthropic's GitHub repository `anthropics/claude-cookbooks`. It is a guide to Skills, which are packages of instructions, executable code and resources that give Claude specialized capabilities such as creating Excel, PowerPoint and PDF files.

The cookbook's README answers her question in its License section: "This cookbook is provided under the MIT License." She can report that the license is MIT. For the details, the README sends readers to the LICENSE file, so that is the document her manager should read for the actual terms.